**Q: I've pointed the `claude` command at our LLM gateway. Where does it read that from, and what other places might my team need to think about?**

The Claude Code CLI takes its gateway variables, such as `ANTHROPIC_BASE_URL` and your credential, from either of two places: your shell's environment or the `env` block of a Claude Code settings file. The CLI is one of several surfaces, meaning places where Claude Code runs. The others are the VS Code extension, the desktop app, GitHub Actions, the Agent SDK, and the cloud surfaces such as Claude Tag and the web. Setup can differ by surface: the VS Code extension uses its `claudeCode.environmentVariables` setting, and the desktop app reads its third-party inference configuration.